**How to take a change to anthropic-sdk-ruby from checkout to pull request**

These steps follow CLAUDE.md, the contributor guide of the repository behind the `anthropic` Ruby gem.

1. Install the bundle with `./scripts/bootstrap`.

2. Run `./scripts/test`, which starts the mock API server (`./scripts/mock`, which needs Node) and then runs the suite. While iterating, run one file with `bundle exec rake test TEST=test/anthropic/…_test.rb`. Live tests against real cloud providers stay off unless `ANTHROPIC_LIVE=1` is set. The Bedrock/AWS unit tests read your `AWS_*` variables and `~/.aws` profiles, so if they fail locally on region, profile or credential lookup, unset `AWS_*` and rerun them with `AWS_CONFIG_FILE=/dev/null AWS_SHARED_CREDENTIALS_FILE=/dev/null`.

3. Format only the files you touched:

```
bundle exec rubocop -a <files>
```

Avoid a whole-tree `./scripts/format`. CI doesn't check formatting, so that command also reflows long lines and restyles `rbi/` and `sig/` signature files you never opened. Line length cannot fail CI, because rubocop runs with `Layout/LineLength` excluded. Trailing whitespace and missing parentheses do fail it.

4. Leave the release files to release automation, which writes `lib/anthropic/version.rb`, `.release-please-manifest.json`, the gem's own entry in `Gemfile.lock`, the `README.md` version block and `CHANGELOG.md`.

5. Run `./scripts/lint` before pushing. It is exactly what CI runs.

6. Rebase onto the current default branch, which is `main` on the public repo, before asking for review. With a stale base, unrelated files appear as "changed".

7. Open the pull request against the default branch. Do not target `next` or push to it. That branch belongs to release automation, and a commit that lands there outside the release flow breaks the sync.